Tasting notes arrive at a wine importer as loose paragraphs, and a script on Claude Opus 5 turns each one into a database row. The script has no checking step, because the replies have always matched the schema. The importer's organization uses customer-managed encryption keys (CMEK), and the developer now wants Claude Fable 5.2.

The script has been relying on structured outputs, which it requests through `output_config.format` and through tools marked `strict: true`. In a CMEK organization, Claude Opus 5 supports structured outputs and Claude Fable 5.2 doesn't.

Every request that moves to `claude-fable-5-2` needs both settings taken out: remove `strict: true` from the tools, and remove `output_config.format`. The checking then becomes the application's job, so the developer adds code that validates each reply, such as confirming that vintage and region are present, before the row is saved.